**Provisioning laptops without parsing terminal text**

Lucía writes the onboarding script that prepares new hires' laptops. It installs Claude Code plugins and then searches the human-readable output for words like "failed", which breaks whenever the wording shifts.

Claude Code 2.1.268 (September 10, 2026) gave her structured output instead. It added `--json` to five commands: `claude plugin install`, `uninstall`, `update`, `enable` and `disable`. It also added `errorDetails` and `noteDetails` to each row of the plugin listing, and `configDirectory` to the authentication status output:

```bash
claude plugin list --json    # each row includes errorDetails and noteDetails
claude auth status --json    # output includes configDirectory
```

Lucía can append `--json` to each plugin command in her script, read `errorDetails` and `noteDetails` per plugin from the list, and take the `configDirectory` value from `claude auth status --json`. Running `claude --version` first shows whether a laptop has 2.1.268.